Persistence usually beats flaky web forms, so a developer at a carpool-matching app prepares to click save again, and to have two coworkers try from their own accounts.

Here a successful retry is the dangerous outcome. The Security posture page in claude.ai told him that the attestation has a comment it no longer shows for his organization. Sometimes the page lets a later save through, and that save can delete the comment without ever displaying it.

Otherwise the page can simply refuse again. Reloading does not end this refusal, and it can apply to every member who is able to attest, even an Owner. He should stop, tell his coworkers not to try, leave the attestation uncleared, and contact the Anthropic account team.